Daniel restricted Claude's shell commands to writing inside his project, then noticed that Claude Code changed a file elsewhere without any shell command being involved. He suspected the restriction was broken.

It was working as designed. Bash sandboxing in Claude Code limits shell commands, but Claude can also read and change files through built-in tools such as Read, Edit and Write. Claude Code runs these tools itself, so the sandbox doesn't limit them. The controls for those tools are Daniel's permission rules and his permission mode, which decide what files they can read or change.

The route Claude takes therefore matters. A change made with the Edit tool is governed by permissions. A change made with a shell command such as `sed` runs in the sandbox by default. To keep the built-in tools away from certain files, Daniel should adjust his permission rules.